The weather service that Anneliese's farm-planning agent calls expects its key in a request header. She wants the stored secret filled in there and nowhere in the request body.

In the `anthropic_beta_vault_credential` resource of the Anthropic Terraform provider, `auth.environment_variable.injection_location` sets where in the outbound request the secret value may be substituted. It has two optional booleans. `body` substitutes the secret when the placeholder appears in the request body, and `header` substitutes it when the placeholder appears in a request header value.

```terraform
injection_location = {
  header = true
}
```

This block goes inside `environment_variable`. Anneliese can leave `body` out, because `body` defaults to `false` when `header` is `true`. The reverse also holds: `header` defaults to `false` when `body` is `true`, so a service expecting the key in the body needs only `body = true`.